**Briefing: Parcel, a job search plugin in the Claude marketplace**

Parcel is a plugin listed in the Claude marketplace at claude.com/marketplace/plugins/parcel. Its maker is Simon Ho, and its listing carries the label "Anthropic verified". These two details answer different questions: the "Made by" line names Simon Ho as the person behind the plugin, while "Anthropic verified" is a mark shown on the marketplace listing.

The listing states the plugin's purpose in four words: "Organize your job search." It then describes what Parcel does in one sentence: "Compare job roles, tailor resumes and cover letters, and prepare for interviews using your saved career profile and job details."

That sentence names three kinds of work:

- **Comparison.** A user can compare job roles with Parcel.
- **Application documents.** A user can tailor two kinds of documents, resumes and cover letters.
- **Interviews.** A user can prepare for job interviews.

It also names two kinds of information that Parcel draws on. One is the user's saved career profile, and the other is job details. By the listing's account, then, Parcel brings together information about the job seeker and information about the jobs.